# Questions and answers: managed settings sources with a Claude apps gateway and Claude Desktop

**Which managed settings source wins?**
Claude Code's `managed-settings.json` file ranks below a managed-preferences plist on macOS and below an HKLM policy on Windows. The Claude apps gateway's own remote managed settings rank above all of those client-side sources.

**Why does that order matter?**
The `parentSettingsBehavior: "merge"` opt-in, which lets Claude Code merge the parent settings that Claude Desktop passes at startup, is read from the selected source. On machines that sign in to the gateway, also set `parentSettingsBehavior` in the gateway policy's `cli` or `code` block.

**Is the gateway's block the selected source for Cowork and Chat?**
No. Those Claude Desktop sessions don't fetch the gateway policy, so its block isn't selected for them.

**What about the Code tab?**
A Code tab session fetches the gateway policy when two things are true: the policy's settings sit under `code`, and the conditions for the Code tab hold. In that case the gateway's `code` settings become the selected source for the session.

**What does the egress allowlist enforce in a Code tab session under a `cli` policy?**
Once the opt-in is set, the allowlist restricts shell commands where the sandbox runs. `WebFetch` is handled differently: hosts on the list are allowed, and hosts off the list are not blocked.